A dedicated virtual machine or a container with minimal privileges is the starting point for any project in which Claude operates desktop software. Such a sandboxed environment is a requirement, and your application provides it. Claude then requests actions (take a screenshot, click, type) and your code carries them out there. The Claude API tool behind this arrangement is computer use, called client-side because execution happens on the application's side.